**Q: Before my Claude Code cloud session's VM was reclaimed, it had a test run going, a couple of subagents working, and a `/loop` active. After I reopen it, do I have to figure out by hand what died?**

For commands and subagents, Claude gets that information. Once you reopen the session from claude.ai/code, Claude Code informs Claude which shell commands stopped, so ask it to rerun those you still need. Claude also learns which subagents stopped and which of them can be resumed instead of restarted from scratch; ask it to continue their work.

Session-scoped scheduled tasks aren't restored on the fresh VM. Ask Claude to schedule them again, or rerun the `/loop` command you used earlier.